The **Permissions** tab of an app holds the **Offline access** setting, which has to be turned on before the app requests the `offline_access` scope in signing in with Claude (beta). That scope gives the app a refresh token representing the other scopes it requested. Three scopes need no such step: an app created for sign-in begins with `openid`, `email`, and `profile` already turned on.